Simple Chat App is a demo in Anthropic's `anthropics/claude-agent-sdk-demos` repository. It is a chat UI built with React and Express and backed by the Claude Agent SDK. The app shows a full conversation loop that runs over WebSocket, with responses that stream. Anthropic intends it for local development only, which means it should not be deployed to production or used at scale.